**Q: We already re-explain our team's process to Claude every time, and it works okay. What would a skill add, and do I have to write one from a blank page?**

A skill, a set of custom instructions for Claude stored in a SKILL.md file, is meant to remove that repetition. Anthropic's guide to creating Skills (November 19, 2025) says their power lies in three things: encoding institutional knowledge, standardizing outputs, and handling complex multi-step workflows that would otherwise require repeated explanation or investment in building a custom agent.

A blank page isn't required. You can write a skill manually or use Anthropic's skill creator template. The guide recommends building your SKILL.md file with the template and then tailoring it from there.